Phase 0 of the cowork-plugin-customizer workflow, in Anthropic's knowledge-work-plugins repository, is called Gather User Intent. It applies only to scoped customization (changing a specific part of a plugin) and general customization (broad changes), not to generic plugin setup. If the user supplied free-form context with the request, Claude records it, uses it to pre-fill answers in Phase 3, where todo items are completed, and skips questions already answered. If not, Claude asks a single short, open-ended question with AskUserQuestion, tailored to what the user asked to customize.